Two complaints reached the developer of a city-planning assistant on the same day. Residents said the quick-answer chat gave zoning rules without looking them up. Staff said the full neighborhood reports took a long time and sometimes stopped unfinished.

Both features run on Claude Fable 5.1, at opposite ends of its effort setting, the control that trades intelligence against latency and cost. The chat runs at `low`, where Claude Fable 5.1 calls search and retrieval tools less often and may answer from memory. The reports run at `max`; at `xhigh` and `max`, the model can think for longer before writing a long deliverable, which can be slow or hit `max_tokens`, the request's output limit.

The developer checks, in evals of the chat, whether searches actually happen at `low`, and compares other levels. For the reports, the fix is to leave room for long outputs at those high levels.